**Worked example: one stored agent, many capped sessions**

A team runs a research agent on Claude Managed Agents and wants each run limited to $5. The example uses the Python SDK's beta namespace.

**Setup, performed once.** The agent is a persistent resource, so it is created a single time and its ID is saved in config, an environment variable or a database.

```python
agent = client.beta.agents.create(
    name="Research assistant",
    model={"id": "claude-opus-5-6", "effort": "high"},
    system="Summarize findings clearly.",
    description="Answers research questions",
    metadata={"owner": "insights"},
)
# persist agent.id as AGENT_ID
```

Here `model` uses the object form, `{id, speed?, effort?, inference_geo?}`, in order to set `effort`. The plain string `"claude-opus-5-6"` would also be accepted when only the ID is needed. The optional `system` string is the system prompt, the optional `description` string describes the agent, and the optional `metadata` object takes any key-value pairs the team chooses.

**Runtime, performed on every invocation.** Sessions are dynamic, so the application creates them through the SDK, while static resources such as this agent could equally be managed with the `ant` CLI.

```python
session = client.beta.sessions.create(
    agent=AGENT_ID,
    environment_id=ENVIRONMENT_ID,
    budget={
        "type": "limit",
        "max_list_cost": {"amount": "500", "currency": "USD"},
    },
)
```

The amount is in cents, so `"500"` means $5. This session budget is a hard, dollar-denominated cap that the platform enforces on this one session. It should not be confused with `task_budget` on the Messages API, which is counted in tokens, is advisory, and helps the model pace itself within a single agentic loop. When the agent's prompt later changes, the team updates the stored agent in place and keeps its ID.